**Headers accepted by List Files**

*Experienced dev, terse question: apart from auth, which headers does the Claude API's `GET /v1/files` take, and are they required?*

Two, both optional strings: `anthropic-version` and `anthropic-workspace-id`. A typical direct call to the Claude API sends the version header alongside the bearer token:

```bash
curl https://api.anthropic.com/v1/files \
    -H 'anthropic-version: 2026-10-21' \
    -H "Authorization: Bearer $ANTHROPIC_API_KEY"
```

You'll see the workspace header in use on Claude Platform on AWS, where the List Files request adds `-H "anthropic-workspace-id: $ANTHROPIC_AWS_WORKSPACE_ID"` next to its SigV4 signing options.